A learner who wants one course that runs from making API requests to Claude on Google Cloud's Vertex AI, through evaluating and engineering prompts, tool use, Retrieval Augmented Generation, Claude's features, the Model Context Protocol, and agents and workflows, and then closes with a final assessment, can find it on Claude Academy. That nine-module course is titled "Claude with Google Cloud's Vertex AI".